# How to Run MCP Tools from an AI Application

An AI application connected to a Model Context Protocol (MCP) server can act for its user through tools, which are functions that the model calls and the server executes. The steps below use a trip to Barcelona and protocol version 2026-07-28.

**1. Discover the tools.** Send `tools/list`. The response is an array of tool definitions, each with schemas, including an `inputSchema` that describes the tool's arguments.

**2. Let the model choose.** The model requests a tool based on context and on what the user asked for. To block the travel dates on a calendar, the call has this name and these arguments:

```json
{
  "name": "createCalendarEvent",
  "arguments": {
    "title": "Barcelona Trip",
    "startDate": "2027-06-15",
    "endDate": "2027-06-22"
  }
}
```

**3. Obtain consent where it is required.** Some tools may need the user's approval before they run. That step helps ensure that people retain control over the actions a model takes.

**4. Execute the tool.** Send a JSON-RPC 2.0 message with the method `tools/call`. Its `params` contain the tool's `name`, the `arguments`, which conform to that tool's `inputSchema`, and a `_meta` object with the protocol version and client capabilities. The JSON above is an excerpt and not a complete message. The server returns the tool execution result.

**5. Repeat for other tools.** No new method is needed. An out-of-office notice uses `tools/call` again, with a different `name` and `arguments`:

```json
{
  "name": "sendEmail",
  "arguments": {
    "to": "team@example.com",
    "subject": "Out of Office",
    "body": "I am out of the office from June 15 to June 22."
  }
}
```

The two tool operations divide the work: `tools/list` handles discovery and `tools/call` handles execution.